**`client.organization.workspaces.members.list` and `add` (Anthropic TypeScript SDK)**

`client.organization.workspaces.members.list` returns the members of a workspace in the Anthropic TypeScript SDK. It calls GET /v1/organizations/workspaces/{workspace_id}/members, and its return type is `WorkspaceMembersPage`. The method `client.organization.workspaces.members.add` puts a new member in the workspace by sending POST to the same path, and it returns a `WorkspaceMember`. Both methods take the workspace ID first and a params object second.

```
client.organization.workspaces.members.list(workspaceID, { ...params }) -> WorkspaceMembersPage
client.organization.workspaces.members.add(workspaceID, { ...params }) -> WorkspaceMember
```